`eligible` and `enabled` are the statuses to watch when opting an AWS account in to Amazon Bedrock zero data retention (ZDR) with the AWS CLI. The first must appear in this check before you proceed:

```bash
aws bedrock get-trusted-access-program \
  --program-identifier anthropic-zdr-platform \
  --region us-east-1
```

The second means that the account is opted in, following this command:

```bash
aws bedrock put-trusted-access-program-account-enrollment \
  --program-identifier anthropic-zdr-platform \
  --opt-in enabled \
  --region us-east-1
```

Delay the opt-in until every request that isn't eligible for ZDR has been moved to another account.